**Q: Our services are in Python and C#. I want one shared env config for Claude in Foundry and was going to set `ANTHROPIC_FOUNDRY_BASE_URL` everywhere. Good plan?**

Not for the C# service. For API key authentication to Claude in Microsoft Foundry, the Anthropic SDK's Foundry client needs an API key plus either a resource name or a base URL, and it reads these environment variables automatically if they're defined:

- `ANTHROPIC_FOUNDRY_API_KEY`: your API key
- `ANTHROPIC_FOUNDRY_RESOURCE`: your Foundry resource name, such as `example-resource`
- `ANTHROPIC_FOUNDRY_BASE_URL`: the full base URL, such as `https://example-resource.services.ai.azure.com/anthropic/`

The base URL variable is an alternative to the resource name in every SDK except C#. For a config shared by Python and C#, set the key and `ANTHROPIC_FOUNDRY_RESOURCE`.